**Reading `found` in `purview_sensitivity_labels`**

`found` is a `type` value of `purview_sensitivity_labels`, the field in the Claude Compliance API's Get file metadata response that reports a file's Microsoft Purview sensitivity labels at upload. On its own, `found` does not mean that the file had a label. Only `found` together with an empty `labels` list means that the file had none. A rule that looks for labeled files must therefore test the entries of `labels`, and not only `type`.